A value of `7500` in `max_jwt_lifetime_seconds` on a new Anthropic federation issuer is too low for Azure managed identity tokens, which can last up to 24 hours. Raise it to `86400`, either by updating the issuer with the Admin API or by opening the Workload identity page in the Claude Console and editing it from the **Issuers** tab. This has to happen after setup, because the `7500` is assigned by the **Connect workload** wizard's **Microsoft Entra** tile, which offers no input for it while the issuer is being created.